A flower-delivery startup has one Java service that does everything: it defines its card-message-writing AI agent, edits that agent when prompts change, and serves customer orders. The founders want a cleaner split before Valentine's Day traffic arrives.

Claude Managed Agents suggests a division into two planes. The control plane, meaning create and update operations on agents and environments, is best owned by the `ant` CLI, which syncs version-controlled definition files through `ant apply`. The data plane belongs to application code, which starts sessions using the stored agent ID via the beta call `client.beta().sessions().create`.

Programmatic provisioning remains possible when it is required. If the startup must call `client.beta().agents().create` from Java, then in production that call goes in setup code. The order handler, being the request path, only reads the saved ID and opens sessions.